The Ideals plugin for Claude, which lets users search, manage and update an Ideals project, includes six project and account tools in its Claude marketplace listing:

```
create_project
close_project
cancel_closure_schedule
get_corporate_accounts
get_current_user
get_attributes
```

Going by their names, the first three concern creating a project, closing it and cancelling a closure schedule. The other three begin with `get_` and refer to corporate accounts, the current user and attributes.